# Lecture notes: reading the data handling terms of Claude token counting

Token counting is the Claude Platform feature that reports how many input tokens a message holds before it is sent to Claude. A counting request takes the same structured inputs as message creation, including system prompts, tools, images and base64-encoded PDFs. Since real prompt content goes to the endpoint, its data handling status is worth knowing precisely.

**1. Scope.** The terms name exactly one endpoint, `/v1/messages/count_tokens`, whose job is to count tokens before sending requests. They describe that endpoint only.

**2. HIPAA.** The status is Eligible, with no further detail attached. A workload that has to meet HIPAA readiness is able to use token counting.

**3. Zero data retention.** The status is again Eligible, this time with a condition: restrictions apply to Covered Models. Anyone who relies on zero data retention should carry that condition along whenever the status is quoted.

| Program | Status for `/v1/messages/count_tokens` | Condition |
| --- | --- | --- |
| HIPAA | Eligible | None stated |
| Zero data retention | Eligible | Restrictions apply to Covered Models |

**Accurate and inaccurate summaries.** "Eligible for both, with restrictions for Covered Models under zero data retention" is accurate. "Eligible for both without limits" omits the restriction. "Covered Models restrictions apply to HIPAA" attaches the restriction to the wrong program.

**A separate question.** Eligibility describes data handling, while availability describes where the feature runs. Token counting is available for the Messages API on select models, depending on the platform.